The Retrieve API Key endpoint of Anthropic's Admin API can be called with curl as shown below. `$API_KEY_ID` is the ID of the key to look up, the optional `anthropic-version` header is set to `2026-10-21`, and the `Authorization` header passes an Admin API key as a Bearer token through `$ANTHROPIC_API_KEY`. The response is an `APIKey` object without the key's secret value.

```bash
curl https://api.anthropic.com/v1/organizations/api_keys/$API_KEY_ID \
    -H 'anthropic-version: 2026-10-21' \
    -H "Authorization: Bearer $ANTHROPIC_API_KEY"
```